The scientific-problem-selection skill's Meta-Framework (Skill 9), in the bio-research plugin of Anthropic's knowledge-work-plugins repository, names four "living documents," meaning files kept in ongoing use after planning ends. `Decision_Tree.pdf` is to be updated monthly and `Risk_Matrix.xlsx` quarterly. The other two are tied to circumstances rather than a calendar: `Adversity_Playbook.pdf` is consulted in a crisis, and `Parameter_Strategy.pdf` is revisited if the researcher gets stuck.